The response's `model` field and its `fallback` blocks show which models ran for a request handled by client-side fallback. Client-side fallback is the beta Claude Platform SDK middleware that retries a refused request on the fallback models a developer lists. When debugging it, reading these two parts of the response reveals the models involved in producing the result.